**Q: Does zero data retention extend to sessions where the agent iterates against a rubric?**

Generally it doesn't. Those sessions use outcomes, a beta feature of Claude Managed Agents in which a grader scores the agent's work against your rubric and the agent revises until the target is met or its iterations run out. Outcomes are not eligible for zero data retention (ZDR).

One exception exists: self-hosted Managed Agents under Legacy ZDR. Both parts of that condition matter, the self-hosted setup and the Legacy ZDR arrangement. Outside that case, treat outcomes as ineligible. Managed Agents sessions are stateful resources whose transcripts persist until you delete them. These terms cover `/v1/agents`, `/v1/sessions` and `/v1/environments`.